Lucía, a developer at an architecture firm, has hard-coded a file name into the formatting instructions on her Python MCP server. Each new project brief means copying the function and changing one word.

MCP prompts, the instruction templates that a server offers to clients, accept parameters. In Python she declares a parameter as a function argument, describes it with `Field(description=...)`, and drops it into the text with an f-string:

```python
from mcp.server.fastmcp.prompts import base

@mcp.prompt(name="format", description="Rewrites the contents of the document in Markdown format.")
def format_document(
    doc_id: str = Field(description="Id of the document to format")
) -> list[base.Message]:
    prompt = f"The id of the document you need to reformat is: {doc_id}"
    return [base.UserMessage(prompt)]
```

One function now covers every brief, since the value supplied for `doc_id` is interpolated where `{doc_id}` appears.